**Finding the right pay period in Gusto**

Nadia owns a dog-grooming salon and has approved this period's hours, though the period doesn't end until Sunday. She wants those hours entered in Gusto, her payroll system.

The payroll-prep skill in Anthropic's small-business plugin gives Claude a fixed sequence for staging a run in Gusto:

1. Call `list_payrolls` filtered to `processing_statuses: unprocessed`, with an `end_date` a few weeks ahead.
2. Take the payroll with the nearest check date.
3. Read it with `get_payroll`.
4. Write the approved hours, PTO (paid time off) and any bonus lines with `update_payroll`.

The forward `end_date` matters in Nadia's case. According to the skill, the date filter on `list_payrolls` applies to the pay period, and a bare call can miss a period that has not ended yet.